Recruitment is behind schedule, and a study coordinator has a willing patient. The review board has approved the protocol but has not yet approved the consent form. Can he enroll the patient today?

Under the NIH/FDA clinical trial protocol template, which comes with the clinical-trial-protocol skill in Anthropic's anthropics/healthcare repository, he cannot. The template's Statement of Compliance offers two example texts, and both say: "Approval of both the protocol and the consent form must be obtained before any participant is enrolled." The approval comes from the Institutional Review Board (IRB), so the coordinator waits until the consent form is approved too.

Later edits follow the same order. In both statements, any amendment to the protocol requires IRB review and approval before the changes are implemented. If his team wants to revise the visit schedule mid-study, the amendment goes to the IRB first.